A graduate student writing a report on how entertainment businesses adopt AI wants one large North American example and needs to state plainly who the company is and which Anthropic product it uses. StubHub fits that brief. Anthropic's case study on StubHub describes it as the world's leading marketplace for live events and lists it as a large company in the entertainment industry, located in North America. The product named is the Claude Platform. StubHub uses Claude through that platform for customer support, where the case study says it delivers instant, accurate help that resolves complex ticketing issues in seconds. In her report, the student can attribute the "world's leading" description to Anthropic's case study and record the use case as ticketing support.